**Can I approve an automated bump of the Anthropic Python SDK to 1.x without review?**

*A dependency bot opened a pull request taking us from 0.x to 1.x. I usually merge these on sight. Harmless?*

Don't treat this one as routine. Going from 0.x to 1.x of the Anthropic Python SDK is a major-version upgrade, and it comes with breaking changes and a new minimum Python version.

Two checks belong before the merge. First, confirm that the Python version in your environments meets the new minimum. Second, go through the breaking changes and update any code that they affect.

Both are spelled out in the authoritative upgrade guide at `https://github.com/anthropics/anthropic-sdk-python/blob/main/MIGRATION.md`, which has before/after code for the breaking changes along with the upgrade command.